`model is not supported` is the error returned when you save an agent on a self-hosted Claude Managed Agents server that hasn't found the agent's model, with `inference.provider` set to `anthropic` or `bedrock`. It can come up with a model newer than the server's release. Check two causes: the server can't read the provider's model list, or Amazon Bedrock lists the model under another ID.